**Can't find the export option in Claude on my phone**

*Our admin says members can export their own data now, but I see nothing on my iPhone. Where is it, and will I get my uploaded files back?*

Switch devices: exports aren't available in Claude for iOS or Claude for Android. Once your organization has turned on "Allow members to export their own data," open Claude on the web or Claude Desktop and go to Settings > Privacy. Your export covers your own chats and links to the artifacts you own. It doesn't include the contents of files you uploaded, so it won't return those to you.